# Style guide: where options belong in our Go code for the Claude API

These conventions cover services that use the Anthropic Go SDK. A `RequestOption` is the closure returned by any function in the SDK's `option` package (`github.com/anthropics/anthropic-sdk-go/v2/option`); it mutates a `RequestConfig`. The SDK accepts these options on the client and on single requests.

**Rule 1: shared settings go on the client.** Pass them to `anthropic.NewClient(...)`. A header set there is added to each request the client makes.

**Rule 2: exceptions go on the call.** List them after the params. Several can appear together:

```go
message, err := client.Messages.New(ctx, params,
	option.WithHeader("X-Some-Header", "some_other_custom_header_info"),
	option.WithJSONSet("some.json.path", map[string]string{"my": "object"}),
)
```

Here the call overrides the client's `X-Some-Header` value and adds an undocumented body field. Comment every `option.WithJSONSet` with its reason, and remember that the path follows sjson syntax.

**Rule 3: read HTTP details through the SDK.** When a handler needs the status code or a response header, declare the variable beside the call:

```go
var response *http.Response
message, err := client.Messages.New(ctx, params, option.WithResponseInto(&response))
if err != nil {
	return err
}
fmt.Println(response.StatusCode, response.Header, message.Content)
```

Handle the error first, then touch `response.StatusCode` or `response.Header`.

**Rule 4: enable tracing in the application, not per call.** Tracing is switched on by registering an OpenTelemetry tracer provider in the application. From then on the SDK emits one span for each request that it sends, and those spans can be forwarded to our observability platform.